After a hackathon at an online furniture retailer, several test callback addresses are still registered on the company's Anthropic organization. Ingrid, who administers the account, wants a Rust cleanup job that shows what exists and removes the leftovers.

The Anthropic Rust SDK covers both halves with its beta resource for organization webhook endpoints, `client.beta().organization().webhooks()`.

First, Ingrid calls `list(WebhookListParams)`. It sends `GET /v1/organizations/webhooks`, and awaiting it returns `Page<BetaOrganizationWebhookEndpoint>`, a page of the organization's webhook endpoints.

For each endpoint she no longer wants, she calls `delete(WebhookDeleteParams)`. That method sends `DELETE /v1/organizations/webhooks/{webhook_endpoint_id}`, where the last path segment identifies the endpoint to remove. Its return type is `BetaDeletedOrganizationWebhookEndpoint`, a separate type from the `BetaOrganizationWebhookEndpoint` entries in the list.